**Interview Prep: "How Do You Know Your Eval Gains Are Real?"**

An interviewer describes a Claude-powered app tuned over six rounds of `/claude-api hillclimb`, the loop that edits an app, reruns a fixed eval and keeps what helps. The score has stalled, and you suspect the measurement. Here are three follow-up questions with strong answers.

**"Several cases score zero in every round. Is the app failing them?"** Possibly not. Infrastructure trouble has a visible form and a hidden one. In the visible form the case errors out before any scorable output exists, through a timeout, a rate limit, an auth failure or broken environment setup. In the hidden form, found in some harnesses, the failure is recorded as a zero. Empty outputs, stall ceilings or exhausted retries in the transcript give it away. Both count as harness/infra failures.

**"You find a real bug in the grader. Can you fix it and score round seven with the new version?"** That alone is not enough. Each earlier variant (one round's version of the app) gets re-graded in place from the outputs already stored. Before the old grades are overwritten, they are compared with the new ones: how many cases moved, and did the order of variants change?

**"What would make you throw out six rounds of work?"** Either of two findings. The former winner no longer ranks first, or its advantage over the baseline version has fallen to noise level. Each means the rounds were optimized against a faulty signal. I would show the user the before/after table and propose starting the loop again from baseline. If the winner keeps first place and its lead holds, the climb carries on from where it stood.